Setting up Workload Identity Federation means configuring issuers and federation rules in the Claude Console, after which the SDK exchanges and refreshes tokens automatically. Anthropic launched the feature on May 4, 2026. It lets a workload authenticate to the Claude API with short-lived OIDC tokens in place of long-lived static API keys. The tokens come from the developer's own identity provider, such as AWS IAM, Google Cloud, GitHub Actions, Kubernetes, Microsoft Entra ID, Okta, SPIFFE, and more.